`anthropic.types.messages.batch_create_params` and `anthropic.types.message_create_params` are the two modules of the Anthropic Python SDK that supply the types for Message Batches API requests on the Claude API. The first provides `Request`, one entry in a batch of asynchronously processed requests. The second provides `MessageCreateParamsNonStreaming`, which holds that entry's Messages API parameters.

```python
from anthropic.types.message_create_params import MessageCreateParamsNonStreaming
from anthropic.types.messages.batch_create_params import Request
```